**Q: An employee is leaving next week, and we use Claude's plugin auto-connect. Once they're out of our Claude organization, is their access to the connected tools gone?**

Not right away. Plugin auto-connect, in beta since Anthropic's November 3, 2026 announcement, signs members in to admin-configured plugins when they log in to Claude. After a person leaves the organization, Claude stops signing them in. Any access that a connected service has already granted, however, stays valid until it expires. Anthropic's advice is to remove the departing person from that service as well, and to do it before their email address is reused. Keep in mind that auto-connect matches members by email.